Compliance API rate limiting on Claude Platform is applied at the level of the parent organization, which gets 600 requests per minute. That allowance is shared by every key, every linked organization and every `/v1/compliance/*` endpoint. Remote session endpoints carry a second request budget in addition to the 600-per-minute limit, and local session endpoints carry no such second budget.